**`pr/approved_by` in Claude Approvals**

`pr/approved_by` is a fact for conditions in `.claude/approvals.yml`. It holds the accounts with write access that approved the current diff, leaving out authors and Claude. A bot counts only if the people list on the right of the condition, meaning the accounts or teams named there, includes it. The fact is normally preceded by `ANY` or `ALL`. It also takes `= empty` and `!= empty`, and those two forms have no `ANY` or `ALL`.

```yaml
"ANY pr/approved_by = acme/security"
"pr/approved_by = empty"
```